Sailors planning a coastal passage keep one chat going with Claude for days, covering tides, harbors and provisions. The C# developer behind the app would rather have the Claude API manage that growing context than write trimming code, and wants a full request to start from.

Compaction, a beta context-management feature, fits this need. In the C# SDK it goes through `client.Beta.Messages.Create`, with types from `Anthropic.Models.Beta.Messages`:

```csharp
using Anthropic.Models.Beta.Messages;

var betaParams = new MessageCreateParams
{
    Model = "claude-opus-5-6",
    MaxTokens = 16000,
    Betas = ["compact-2026-01-12"],
    ContextManagement = new BetaContextManagementConfig
    {
        Edits = [new BetaCompact20260112Edit()],
    },
    Messages = messages,
};
BetaMessage resp = await client.Beta.Messages.Create(betaParams);
```

Here `client` is an `AnthropicClient` and `messages` holds the conversation so far. `Betas` carries the beta flag, `ContextManagement` carries the compaction edit, and the reply comes back as a `BetaMessage`. This `MessageCreateParams` is the beta namespace's class, which has no `Beta` prefix in Anthropic 13.1.0.